**Reading a submission: which domain does publishing ask about?**

Consider this OAuth app, about to be published for Sign in with Claude (a beta feature whose behavior can change):

- Homepage: `https://www.example.com`
- Redirect URIs: `https://login.example.com/callback` and `https://tenant.example.net/callback`, the second on an authentication vendor's domain
- Also offers: Linked billing

Three hostnames appear, yet only one domain matters for proof at publication. An app takes its domain from its homepage, and a leading `www.` doesn't count as part of a domain, so this app's domain is `example.com`. Proving it means adding the TXT record that the Claude Console gives you under **Prove your domain** and clicking **Check**. A DNS change can take up to 48 hours to take effect.

That one proof also reaches `login.example.com`, because a proven domain covers its subdomains. It lasts, too: once proven, a domain stays proven.

The vendor's address needs no proof before publishing. Only the homepage's domain is required, and a redirect URI is allowed to be elsewhere. Timing matters here. Register the vendor URI before you publish, because a non-local redirect URI added once the app is live must be on a proven domain.

The last line of the configuration changes the procedure. An app that offers Linked billing alongside sign-in is tested and published by the Linked billing instructions, while the sign-in rules remain in force for it. Linked billing is available only to a confidential client, the type whose back end authenticates with a client assertion or a client secret, so this app must have client authentication set up.